**Compliance activities and case responses on Claude Platform on AWS**

*Which IAM action lets a role list compliance activities, and which lets it respond to a review case? Are those logged like inference calls?*

Claude Platform on AWS maps `GET /v1/compliance/activities` to `aws-external-anthropic:ListComplianceActivities`. Responding to a review case with `POST /v1/compliance/review/cases/{id}/respond` requires `aws-external-anthropic:RespondToAccountComplianceReviewCase`. The grants are independent, so a role that lists activities cannot respond to a case unless it also holds the second action.

CloudTrail categorizes them differently from inference. Every compliance action is a Management event, because these are organization-scoped control-plane operations. Inference calls such as `POST /v1/messages` are Data events, the high-volume, data-plane class.